A developer inspecting a Claude API reply may come across a block that appears to have nothing in it. With Claude Opus 5.6 this is the default look of a block that carries Claude's complete thinking in encrypted form. Such a piece is a thinking block, the kind that records what Claude thought before giving its answer, and it belongs in the saved conversation unchanged.